**Q: My Claude Approvals classifier has said "no result recorded yet" for a while. I figured the line refreshes by itself when the run finishes. Is it hung?**

Not necessarily. That text is what a classifier's line shows at first, and a run can take up to 10 minutes, or longer where the classifier's `def.yml` sets a longer time limit. Under an enforced rule, the line also stays as it is when the run ends.

The answer appears the next time Approvals evaluates the pull request, for example when someone approves it or requests changes. The line then reads something like "`repo/change_risk`: reported `low` (advisory)". Claude Approvals is a public beta feature for Team and Enterprise plans.